The only defense a locally installed MCPB server has is the code in its own tool handlers, the functions that run when a tool is called. The reason is privilege. Once running, the server holds every permission of the user who installed it, so any file that user can read, any process and any network endpoint are within its reach. This position comes from `local-security.md`, the hardening reference of the `build-mcpb` skill in Anthropic's `mcp-server-dev` plugin, which expects developers to build that defense themselves.